Google Cloud (Anthropic managed) exposes the Remove a Telemetry Destination Workspace endpoint through `claude.googleapis.com`. The usual `/v1/organizations/telemetry_destinations/...` path comes after a prefix that names the project, the `global` location and `claudeOrganization/invoke`. The command below takes one workspace off a telemetry destination's workspace list:

```bash
curl https://claude.googleapis.com/v1/projects/$ANTHROPIC_GOOGLE_CLOUD_PROJECT/locations/global/claudeOrganization/invoke/v1/organizations/telemetry_destinations/$DESTINATION_ID/workspaces/$WORKSPACE_ID \
    -X DELETE \
    -H 'anthropic-version: 2026-10-21' \
    -H "Authorization: Bearer $(gcloud auth application-default print-access-token)"
```

The Bearer token comes from `gcloud auth application-default print-access-token`.